**Checking whether a company can push chat messages into Claude Code**

An IT administrator named Tomasz receives a request from his engineers: they want to message their running Claude Code sessions from Discord. Half of them sign in through the company's claude.ai Enterprise organization, and the rest use Claude through Amazon Bedrock.

The feature they are asking for is Claude Code channels, MCP servers that push events into an open session. Channels are in research preview and require Anthropic authentication, either through claude.ai or with a Console API key. They are not available on Amazon Bedrock, Google Cloud's Agent Platform or Microsoft Foundry, so the Bedrock group cannot use them in its current setup.

For the claude.ai group, two more conditions apply. Team and Enterprise organizations must explicitly enable channels, and feature-flag fetching has to stay on in Claude Code.